**Q:** We keep all KMS keys in a central security account, in a single home region. OK to put the key for Claude Platform on AWS there too?

**A:** Only if that account hosts your Claude organization and that region is the workspace's region. For customer-managed encryption keys (CMEK) on Claude Platform on AWS, create the key in the AWS account that hosts the organization, in the same region as the workspace it will protect.

In the AWS KMS console, switch to that region first, then open **Customer managed keys** and click **Create key**. From the AWS CLI, set the region with `--region`, where `key-policy.json` holds your key policy:

```bash
aws kms create-key \
  --region <REGION> \
  --description "Anthropic CMEK" \
  --key-usage ENCRYPT_DECRYPT \
  --policy file://key-policy.json
```